"Major-version upgrade guide," for Anthropic's SDKs, means an authoritative change list whose subject is the SDK package itself as it crosses from one major version to the next. The Python SDK supplies the example: its guide covers the step from 0.x to 1.x and is published as `MIGRATION.md` in the `anthropic-sdk-python` repository on GitHub. Such a guide is the thing to read when the version number of the installed SDK package is what changes.